One endpoint that covers all systems, with evals and production each given their own service identity and route, is something Anthropic tells agent teams to request in week one. The work usually falls to platform and security teams, and two tasks can delay it: designing the authentication, and opening a network path to private systems. This component is the MCP gateway, as listed in the article "Don't let infrastructure slow down your agent build."